Restoring an MCP server to the Claude for Microsoft 365 add-in by deleting its rule can unblock a tool in two products at once. The formerly "blocked" tool becomes able to run in the add-in and also in Claude Desktop. Keeping the block means leaving the rule in place, which leaves the server unavailable in the add-in. This trade-off exists because both products depend on one set of tool rules in the Enterprise Admin Console.